The **Microsoft 365** card on the Claude for Government Config page is where an administrator configures the Microsoft 365 connector for Claude Desktop. Select the **Integrations** category, expand the card, fill in the form and save. The form has five fields: **Tenant ID**, **Client ID**, **Azure cloud**, **Access** and **Optional tools**. **Tenant ID** takes the **Directory (tenant) ID**, and **Client ID** takes the **Application (client) ID**. Both values come from the Overview page of the application registered in Microsoft Entra.